One cache loss is cheaper than two, so a cache-breaking change on the Claude API is best paired with a break that was coming anyway. In a long agent session, that means waiting for a compaction and applying the change on the request that follows it, never on the one that sets it off. Starting a new conversation offers the same opportunity. This timing applies to changing top-level `effort` and to moving to another model, which loses the prompt cache because caches are per-model.